Kenji was about to write his own forward proxy. His spreadsheet-cleanup product runs agents on his company's servers, and he wants their commands to talk to two known services and nothing else on the internet.

The release archive for self-hosted Claude Managed Agents already includes such a proxy. It is the egress gateway, `cma-egress`, and it stands between the sandboxes and the internet. It is off by default, so Kenji has to turn it on.

Once it runs, two limits apply. Sandboxes reach the internet only through the gateway, and the gateway connects only to hosts listed in the server's `egress.allowed_hostnames` setting. Kenji lists his two services there as exact public hostnames, along with every host that his agents' commands download from. A host missing from the list gets no connection from the gateway.